**Progressive disclosure in Claude API prompts**

Progressive disclosure is an approach to lowering input-token cost on the Claude API. Each request carries only what the task needs, and the model fetches anything else on demand, for example through a tool. The approach has a limit: shrinking the prompt prefix does not guarantee a cheaper completed task. Content that the model once read inline may now cost discovery turns, which are extra turns spent finding and retrieving it. For that reason, every such change should be validated against the project's eval, with cost and quality read together.